A tenant ID or region name that arrives in an HTTP header of a Model Context Protocol (MCP) request does not prove that the caller may use that tenant or region. Before granting access, the value has to be checked independently against the permissions of the authenticated user. Elevated privileges likewise cannot rest on a header value alone unless the server enforces rate limits and quotas. Both are MUST-level requirements of SEP-2243, HTTP Header Standardization for Streamable HTTP Transport, created 2026-02-04. That proposal has Final status and does not reflect later protocol changes, which the current specification covers.